# Decision guide: can my cloud platform count tokens for my Claude model?

Token counting estimates the input tokens in a Claude request before the request is sent. Whether it is available depends on the API you build on, the platform you run on and, in one case, the model.

**Are you building on Managed Agents?** Token counting is not available there. The remaining questions concern the Messages API, which is where the feature is offered.

**Are you on Microsoft Foundry?** The model choice does not restrict you, because Foundry supports token counting through the Messages API for all models.

**Are you on Google Cloud?** Who manages the offering makes no difference to availability. Claude Models on Google Cloud (Google managed) covers all models, and Claude Models on Google Cloud (Anthropic managed) does too.

**Are you on AWS?** The answer splits three ways:

| AWS platform | Models with token counting |
| --- | --- |
| Amazon Bedrock | All models |
| Claude Platform on AWS | All models |
| Amazon Bedrock (bedrock-runtime) | Claude Opus 4.6, Claude Opus 4.5, Claude Sonnet 4.6, Claude Haiku 4.5 |

A team that plans to count prompts for Claude Opus 5.6, for example, can do so on the first two AWS platforms. That model is outside the four supported on bedrock-runtime. A team that uses Claude Sonnet 4.6 can count tokens on any of the three.